Claude Opus 5 is priced at $5 per million input tokens and $25 per million output tokens. Input tokens are the units of text sent to the model, and output tokens are the units it generates in reply. Anthropic set these rates at the same level as those of Claude Opus 4.8, so moving from Opus 4.8 to Opus 5 does not change the per-token price.